**The `thinking-binding-controls-2026-08-01` beta header as a pre-migration tool**

`thinking-binding-controls-2026-08-01` is the beta header that lets a Claude Fable 5.2 request drop invalidated thinking blocks and report them. It supports a test for code that assembles the Messages API `messages` array itself. Run a session against `claude-fable-5-2` with the header and this setting:

```text
prefix_mismatch_behavior: "drop_block"
```

Log `input_transformations` throughout the session. Each `prefix_binding_mismatch` entry points to a thinking block whose preceding `system` prompt, `tools` or messages were changed, and every one of them needs a fix before production traffic moves.